During a domain migration, Sam's web team forwarded the old hostname to the new one with a 301. Browsers coped without trouble, but trace export from the Claude API stopped completely.

The Claude API never follows a redirect when it delivers to a telemetry destination, the OpenTelemetry endpoint that an organization has registered. One answer with a 3xx status is enough to disable the destination at once; there is no waiting period as there is for sustained failures. The object then shows:

```json
{
  "state": {
    "type": "disabled",
    "reason": {
      "type": "redirect"
    }
  }
}
```

In Sam's case `delivery_health.traces.last_error` would read `redirect (status 301)`. The registered URL has to be one that answers deliveries directly, so Sam needs the new hostname in `endpoint_url`. Spans produced while the destination was disabled aren't delivered later.